**Troubleshooting `environment_variable` vault credentials in Claude Managed Agents (beta)**

An `environment_variable` credential, stored in a user's vault, lets a CLI, SDK or direct API call authenticate through an environment variable. These entries cover common surprises.

**The variable's value in the sandbox isn't my secret.** That is the intended behavior. The variable named by `secret_name` holds an opaque placeholder. Only when the agent makes an outbound request is the placeholder exchanged for the real secret, at egress, which keeps the value out of the agent's view. The mechanism works for clients that put the value into the request verbatim, so check how your client uses it.

**The host is listed on the credential, but the agent can't reach it.** The credential's `allowed_hosts`, inside `networking`, decides which requests get the secret. It grants no network access. The environment must allow the domain as well, either with `unrestricted` networking or by naming it in its `allowed_hosts`.

**The agent reaches the host, but the secret isn't substituted.** Check the other level. If the credential uses `"type": "limited"`, the secret is substituted only for hosts in its list. A secret-substituted request needs the domain covered by both the credential and the environment.

**I can't list every domain ahead of time.** Set the credential's `networking` to `"type": "unrestricted"`. Where the hosts are known, a limited list is strongly recommended, since it stops your key from ever reaching an unauthorized host.

**The session runs in a self-hosted sandbox.** Environment variable credentials aren't supported there yet. You can reproduce the behavior by operating your own proxy that swaps placeholder values for the real secrets at egress.